**What Cowork displays for an HTTP 402 refusal**

When an organization's gateway or inference provider turned down a request with status HTTP 402, Cowork in Claude Desktop used to report "Something went wrong". For third-party (3P) deployments, the v4.4212.0 release of 2026-10-29 changed what the person sees: no Try again button is offered, and the text reads "Billing issue".